Late on a Thursday, an on-call engineer named Rafael sees that a release has failed. He is already talking with Claude about the code, and he doesn't want to jump between browser tabs to hunt down what went wrong in the deployment.

The Harness plugin in the Claude marketplace is meant for this kind of moment. According to its listing, a user can ask Claude to trace a failed deployment, and Claude acts directly on Harness, with no tab switching required. Rafael puts the request to Claude in the conversation he already has open.

Tracing a failure is one of four example requests that the Harness listing gives. The others are shipping a build, toggling a feature flag, and checking cloud costs. Once the cause is fixed, Rafael could ask Claude to ship the build as well.